Claude Enterprise's project tags feature, which is in beta, tracks spend by cost center or by any other category that an organization chooses. It has an input side and an output side. On the input side, claude.ai projects receive labels called project tags, which your systems set through the Admin API. On the output side, reports group the organization's Claude Enterprise usage and cost by those tags. A project labeled with `cost_code` set to `CC-4410`, for example, has its usage counted under that code.